**Q: Where do I even start with breakout rooms in the Zoom Windows Meeting SDK? What do I write first, and what do I include?**

Start with a listener. The first step is to implement `IMeetingBOControllerEvent`, the interface through which your app receives role assignment callbacks. Those callbacks deliver the interfaces for the five breakout room roles: Creator, Admin, Attendee, Data and Assistant.

The example listener in the partner-built Zoom plugin, from Anthropic's `knowledge-work-plugins` repository, includes the header `meeting_service_components/meeting_breakout_rooms_interface_v2.h` and uses the namespace `ZOOM_SDK_NAMESPACE`. Its file, `BOControllerEventListener.h`, begins as follows:

```cpp
#pragma once
#include <windows.h>
#include <cstdint>
#include <meeting_service_components/meeting_breakout_rooms_interface_v2.h>
#include <iostream>

using namespace ZOOM_SDK_NAMESPACE;

class BOControllerEventListener : public IMeetingBOControllerEvent {
```